**Q: Our admin console blocks remote downloads with `none`. Could a Windows user get around that?**

Yes, on a Windows device that has no machine policy in `HKLM`. There, Claude Desktop counts a per-user policy in `HKCU` as a policy of only app-behavior keys, and such a policy's `remoteFileDownloads` value beats the Enterprise Admin Console's. Anyone able to write to `HKCU` can therefore set `all` over your `none` and download files of any size from an SSH host or WSL Code session, apart from the types Claude Desktop refuses.

While a machine policy holds `remoteFileDownloads`, Claude Desktop applies nothing from a per-user policy. Before deploying one, update to Claude Desktop 5.1231.0 or later and move your `HKCU` settings into `HKLM`. Even when enforced, `none` doesn't stop users from opening those files in the app.